Before turning on caching in his company's support tool, Darnell, an engineering manager, asks a plain question: where is the measurement of what happens with caching switched off? A comparison needs a starting point.

In the Claude Cookbooks latency optimization results, that starting point is `baseline.jsonl`, found in `latency_optimization/results` of the anthropics/claude-cookbooks repository. None of the requests behind its lines carried `cache_control`, and the `caching` field on each line says "off".

It is a small, complete run: 462 task attempts were run and all 462 count, over 3 rounds and 1 setting. No attempt was left out by rule. Each line is one task attempt. For the cached side of the comparison, Darnell can turn to `sweep.jsonl` in the same folder, where every line has `caching` set to "on".